A spreadsheet assistant sometimes receives broken arguments for its row-writing tool. The developer's stopgap is to swallow the error silently, so Claude is never told that the rows were not written.

The tool uses fine-grained tool streaming on the Claude API (`eager_input_streaming` set to `true`), where input is streamed without server-side validation and the accumulated text might be invalid or incomplete JSON. When that happens, the tool cannot be run. The client should report the failure back to Claude instead, using a tool result: a `tool_result` content block that carries the call's `tool_use_id` and has `is_error` set to `true`. Its `content` can hold the unparseable text wrapped under the key `INVALID_JSON` and serialized to a string.

One exception applies: a strict tool call whose block stays open is left out of the next request.